**Self-check: matching cloud platforms to Anthropic Python SDK install commands**

Cover the answers and try each question first. An "extra" is the bracketed name in a pip command that adds optional support to the base `anthropic` package.

**1. What does `pip install anthropic` give a Python application?**
It installs the Anthropic Python SDK, which provides access to the Claude API with synchronous calls, asynchronous calls and streaming. The SDK also integrates with five platforms: Amazon Bedrock, Claude Platform on AWS, Claude Models on Google Cloud (Anthropic managed), Claude Models on Google Cloud (Google managed), and Microsoft Foundry.

**2. A colleague says, "We're on AWS, so install the AWS extra." Is that enough information?**
No. Two integrations involve AWS, and each has its own extra. Ask which one the team uses:

```bash
pip install "anthropic[bedrock]"   # Amazon Bedrock
pip install "anthropic[aws]"       # Claude Platform on AWS
```

**3. Which extra goes with Claude Models on Google Cloud (Anthropic managed)?**
The answer is `google_cloud`, installed with `pip install "anthropic[google_cloud]"`.

**4. What is `vertex` for, then?**
It covers the other Google Cloud offering, Claude Models on Google Cloud (Google managed). The command is `pip install "anthropic[vertex]"`. The words in parentheses decide the extra: Google managed takes `vertex`, and Anthropic managed takes `google_cloud`.

**5. Which of the five platforms needs no extra?**
Microsoft Foundry. Its support ships in the base package, so `pip install anthropic` is the complete command.

**6. How many of the five platform integrations use an extra?**
Four do: `bedrock`, `aws`, `vertex` and `google_cloud`.